Google Cloud customers can stream status lines about Claude's current work on either Claude Models on Google Cloud offering, Anthropic managed or Google managed. The same is true on Microsoft Foundry, Claude Platform on AWS, Amazon Bedrock and the Claude API. On all of them the feature, thinking titles on the Messages API, is in beta and requires the `thinking-display-titles-2026-12-01` header. Its zero data retention status is eligible, subject to restrictions that apply to Covered Models.